**Everything for one agent in a single folder**

Splitting a Claude Managed Agents setup across `agents/`, `environments/`, `vaults/` and `deployments/` is optional. An agent called summarizer can live in `agents/summarizer/agent.md`, with `environment.yaml`, `vault.yaml` and `deployment-nightly.yaml` next to it. Since `agent.md` and `environment.yaml` are named only for their kind, they take their name from the `summarizer` directory. `vault.yaml` still requires `type: vault`, because it is outside `vaults/`. This one-directory-per-agent layout is supported by `ant apply` in the Anthropic CLI (2.18.0 or later).